City planners chat with a flood-modelling assistant while simulations run in the background. Its developer wraps result delivery in error handling only when the chat has been idle, reasoning that an active conversation must still be alive on the server.

That reasoning doesn't hold for Claude Messages API message threads (beta, header `message-threads-2026-08-12`) combined with async tools. Any continue request carrying a late result, meaning the output of a call that kept running past its turn, can return a 404 error with code `thread_not_found`, including on a thread used moments ago. Every such request needs the handler. With the Python SDK, read the code from the error body:

```python
def error_code(e: anthropic.APIStatusError) -> object:
    body = e.body if isinstance(e.body, dict) else {}
    return ((body.get("error") or {}).get("details") or {}).get("error_code")
```

On `thread_not_found`, replay your own copy of the conversation, simulation result included, with `thread={"type": "create"}`.